**A grant with no agent name, scope or account identifier**

Expect some JWTs from Claude Managed Agents to carry none of the values that customers choose. In a workload authorization grant (beta), the agent's name, cut to 64 characters, might be left out. A scope is present when the customer's credential has one configured, and your identifier for their account is present when the credential includes it. These values travel in `nickname`, `scope` and `aud_tenant`. If your authorization server relies on `aud_tenant`, reject a grant that lacks it, and don't use `nickname` for authorization.